**Case study: moving a Claude Enterprise MCP tunnel to a new cluster**

An operations group wants its MCP tunnel off an aging Kubernetes cluster. One tunnel can have several installs of the tunnel stack, so the group adds an install on the new cluster and then removes the old one. Removing a single install leaves the tunnel and its connectors in place. The procedure is not for the last install; in that case, you remove the tunnel itself.

The group works through seven steps in order:

1. Find out which installs share the certificate authority (CA).
2. Move the CA if added hosts stay. This applies only to a Docker Compose first host, so the group skips it.
3. Test a remaining install.
4. Stop the departing install.
5. Revoke its tokens.
6. Revoke its CA if nothing else uses it.
7. Delete its credentials.

For step 3, a member makes a tool call through the connector. Within 2 minutes, an engineer reads the proxy log in the new cluster's context:

```bash
kubectl -n mcp-tunnel logs -l app.kubernetes.io/component=gateway \
  -c mcp-proxy --prefix --tail=-1 --since=2m | grep "request completed"
```

Once a line shows status `200` or `202`, the engineer switches to the old cluster's context for step 4:

```bash
kubectl -n mcp-tunnel scale deployment/mcp-tunnel --replicas=0
kubectl -n mcp-tunnel wait --for=delete pod --timeout=330s \
  -l app.kubernetes.io/instance=mcp-tunnel,app.kubernetes.io/component=gateway &&
  helm uninstall mcp-tunnel -n mcp-tunnel
```

A timeout on the wait would call for `kubectl -n mcp-tunnel get pods`, to look for a stuck pod before repeating the commands.

Step 5 needs an Owner of the organization, who finds the old install's connect token and its setup token by name on the tunnel's page and revokes both. Had the two clusters shared one connect token, the group would have kept it and replaced it on the new cluster after step 7.